Atlassian's internal AI platform serves models across the company's products, and Claude runs on it. According to Anthropic's Atlassian case study, its center is an AI model gateway built on Gemini Enterprise Agent Platform (formerly Vertex AI), the primary routing path that manages and interconnects AI workloads across providers. Atlassian scales this framework on Google Kubernetes Engine alongside Google Cloud's GPUs and TPUs. "In the world of AI, you cannot use one tool for everything," said Sherif Mansour, Atlassian's Head of AI.